**Q: I've always heard that you should change the model last when cutting Claude costs. A teammate wants to test models almost at the start. Who's right?**

That depends on whether your app has an eval, a scored test set for quality. "Model last" is the rule for apps without one: there, a model swap is the riskiest change, so it goes at the end.

With an eval, your teammate is right. The model × effort walk, which steps through combinations of Claude model and effort setting, comes early in the search. The reason is detection: the cheaper configuration may be a stronger model running at lower effort, and an eval lets you see that result in measured cost and score. The two orders differ on purpose, so pick the one that matches your situation.